Building a usage or cost request by hand, without the Anthropic SDK or the `ant` CLI, means supplying three headers yourself. One authenticates: `x-api-key` for a key or, in its place, `authorization: Bearer` for an access token. Another is `anthropic-version`. The last is needed because the Usage and Cost Analytics API on Claude Platform is in beta: `anthropic-beta: analytics-usage-cost-2026-08-24`. The version and beta headers belong on every request, and the SDK and CLI attach those two automatically.